A developer at a property management platform is writing setup instructions for a large landlord that will hold its own Amazon S3 bucket. Her draft attaches a template she saved earlier, with a note asking the landlord to paste in two identifiers by hand.

For Enterprise Frontier Safeguards (EFS) with a customer-held bucket, the Claude Console supplies what the customer needs. The **Connect storage** dialog box has a Create in AWS step, and the customer runs only the file from that step. The step's commands already carry two values: the platform's organization ID and the customer's user profile ID.

She drops the saved template and the paste-in note. Her revised instructions give the landlord the file and commands from Create in AWS. The CloudFormation and Terraform copies in Anthropic's documentation remain useful to the landlord for reviewing role policies only.